A member of a Team or Enterprise organization can have access to Claude Cowork and still lack access to Claude's browser extension. Giving someone Cowork doesn't pass any rights along to the extension, because the two are governed by different permissions. An admin who wants that member to have Claude act on websites through Chrome has to check the permission that belongs to Claude in Chrome itself.